**Questions to settle before using Hostinger Connector**

Hostinger Connector is a plugin in the Claude marketplace that brings Hostinger services into Claude Code, where a user can deploy, manage and monitor them. The questions below concern verification, setup and sign-in.

*Has the developer been verified?*
Yes. The plugin's developer tier in the Claude marketplace is Verified. That label applies to plugins from developers whose identity Anthropic has verified.

*Does anything have to be installed on my computer?*
No. Claude connects through the plugin to Hostinger's remote MCP server. Because that server is not run locally, the plugin requires neither Node.js nor npm on your machine, and no local server.

*How do I sign in?*
The plugin accepts two methods:

- **Browser sign-in with OAuth.** This takes place on first use of the plugin.
- **An API token.** You obtain it from hPanel and set it as `HOSTINGER_API_TOKEN`.

The listing presents these as alternatives, so you choose one or the other. If you have not set a token from hPanel, the browser sign-in on first use is the route that applies.

*What can I do once connected?*
The listing describes shipping sites and apps, managing domains and DNS, running WordPress and operating VPS servers, all without leaving your coding environment.